Most setups for bringing your own encryption key to Anthropic have you put an Anthropic organization ID on the key. One product departs from that pattern: its key policy names your AWS account and not the organization ID. Check which product you are on before writing a key policy for customer-managed encryption keys (CMEK), because the account-based form is the one for Claude Platform on AWS.